**Q: Where in the JSON does Claude say which site a sentence came from after a web search? I was looking for a top-level sources list.**

The attribution is attached to the text itself. With the Claude API's web search tool, citations are always enabled and appear in a `citations` array on Claude's `text` blocks:

```json
{
  "type": "web_search_result_location",
  "url": "https://en.wikipedia.org/wiki/Claude_Shannon",
  "title": "Claude Shannon - Wikipedia",
  "encrypted_index": "Eo8BCioIAhgBIiQyYjQ0OWJmZi1lNm..",
  "cited_text": "Claude Elwood Shannon (April 30, 1916 – February 24, 2001)..."
}
```

`url` and `title` identify the cited source, and `cited_text` holds up to 150 characters of the cited content. Those three fields don't count toward input or output token usage. `encrypted_index` is a reference that you must pass back in multi-turn conversations.